A game designer asks Claude, in one long prompt, for a main dictionary of athletes plus a separate dictionary for each one. Her script grabs everything from the first `{` to the last `}` and fails, because that span holds several objects.

When a very long, complicated prompt produces multiple JSON outputs, a brace search is not enough. The Claude Cookbook's "JSON mode" recipe has Claude place each item in specified tags instead, a technique that works on every Claude model. Its prompt says "Put this dictionary in <athlete_sports> tags" and "Put each of these additional dictionaries in separate <athlete_name> tags." A Python regex then collects them from the reply text, `message`:

```python
import json
import re

def extract_between_tags(tag: str, string: str, strip: bool = False) -> list[str]:
    ext_list = re.findall(f"<{tag}>(.+?)</{tag}>", string, re.DOTALL)
    if strip:
        ext_list = [e.strip() for e in ext_list]
    return ext_list

athlete_sports_dict = json.loads(extract_between_tags("athlete_sports", message)[0])
athlete_name_dicts = [json.loads(d) for d in extract_between_tags("athlete_name", message)]
```